**A repository can carry instructions for the agent**

Before giving a Claude Managed Agents (beta) agent a GitHub repository to work on, decide whether you trust its contents as instructions and not merely as code. Part of a mounted repository is loaded as agent instructions, with nobody reviewing it first, whenever the agent has the `read` tool. The recommendation is to leave untrusted repositories unmounted. The instructions come in as skills, loaded from the directory `.claude/skills`.